**Q: How do I disable the classifier review during plan mode in the Claude Agent SDK?**

Set `useAutoModeDuringPlan` to `false`. You can put it in either of two places: the `settings` option you pass to `query()`, or your user settings. Without that change the review is on by default, which means that in the `plan` permission mode, when auto mode is available, Claude Code can send calls such as shell commands and web fetches that no allow rule approves to auto mode's classifier instead of your `canUseTool` callback.

The setting isn't the only way the review ends up off. From February 16, 2027, on Claude Code v2.1.348 or later, it can also be off in sessions such as those on a cloud provider.